`claude mcp list` shows a parse warning when Claude Code finds a malformed entry in `.mcp.json`, the project file that defines Model Context Protocol (MCP) servers. The warning names the offending field. Claude Code skips the malformed entry and still loads the other servers in the file. Run the command from your shell:

```bash
claude mcp list
```